**Stop sequences on the Claude API**

Stop sequences are strings that you specify in a Claude API request, through the `stop_sequences` parameter, to end generation. When one of those strings appears in the output, generation halts. They are the content-aware complement to `max_tokens`, the hard ceiling on tokens generated in a single response: `max_tokens` stops at a token count, whereas a stop sequence stops on what the model has actually written.